Claude Code users who want Appwrite tooling, specifically deployment commands, SDK skills and MCP servers for Appwrite, can find all three bundled in a single plugin. The MCP servers in that bundle include the hosted Appwrite MCP server. The plugin carries the name Appwrite, and its listing appears in the Claude plugin marketplace at claude.com/marketplace/plugins/appwrite.